Status tables in the `/claude-api hillclimb` workflow summarize what each round of changes did to a Claude-powered app's eval results. The table is written at the top of `narrative.md`, the run's summary file, after every round, and it is kept current as the loop proceeds. It serves as the per-round record. Because it is written to a file, it remains on disk even when the run is headless.